**PDF conversion for illustrated Word documents**

PDF is the format to convert to when a .docx file contains images and has to be sent to the Claude API. The `document` content block doesn't support .docx, but it does take PDFs. Once the file is converted, Claude's PDF support applies, and it brings built-in image parsing. The conversion has a second benefit: citations from the PDF document can be used. A converted file uploaded through the Files API as `application/pdf` is referenced by its `file_id` in a `document` block.